In Part 4 of the cold-start interview, the setup conversation for Anthropic's commercial-legal plugin, Claude makes two document requests in order. It first asks for the team's standard templates, its own paper for the agreement types it uses most, since templates show the starting position before negotiation. It then asks for 5-10 recent signed agreements, adding that 20 gives a clearer pattern of where positions actually land. Users with fewer than five are asked to share what they can.